Midway through moving a parking-garage billing system from Maven to Gradle, a Java developer is asked to add an assistant that writes and runs reconciliation scripts. Until the move is finished, both build files have to declare the same dependency.

The assistant fits Claude Managed Agents, a beta feature that runs an agent in a sandbox, and the Java code reaches it through the Anthropic Java SDK. Three values identify that SDK: the group is `com.anthropic`, the artifact is `anthropic-java`, and the version used in the Claude Managed Agents quickstart is `3.27.0`.

Gradle joins the three values with colons in a single line:

```kotlin
implementation("com.anthropic:anthropic-java:3.27.0")
```

Maven puts the same values in separate `groupId`, `artifactId` and `version` elements:

```xml
<dependency>
    <groupId>com.anthropic</groupId>
    <artifactId>anthropic-java</artifactId>
    <version>3.27.0</version>
</dependency>
```